# Glossary: the state kept by a Managed Agents tool loop

Anthropic's TypeScript reference custom tool loop for Claude Managed Agents (`client.beta.sessions`) answers the agent's tool calls. Five variables hold its state, and its `track(event)` function updates four of them.

```typescript
const seen = new Set<string>();
const calls = new Map<string, ToolCall>();
const states = new Map<string, string>();
const tasks = new Map<string, AbortController>();
let done = false;
```

**`seen`**: IDs of handled events. An ID is added only when `event.processed_at` is set. `track` returns early for an event that has no `id` or whose ID is already here. Of the unprocessed events it skips only `user.tool_confirmation`, which is merely queued and can still be dropped by the server.

**`calls`**: every `agent.custom_tool_use`, `agent.tool_use` and `agent.mcp_tool_use` event. `ToolCall` is the union of `BetaManagedAgentsAgentCustomToolUseEvent`, `BetaManagedAgentsAgentToolUseEvent` and `BetaManagedAgentsAgentMCPToolUseEvent`, all under `Anthropic.Beta.Sessions`. The loop reads `id`, `type`, `name`, `input`, `evaluated_permission` and `session_thread_id` from a call.

**`states`**: progress per call ID. A result event replaces whatever was there with `"closed"`, finding the call through `custom_tool_use_id` on `user.custom_tool_result`, `tool_use_id` on `agent.tool_result`, or `mcp_tool_use_id` on `agent.mcp_tool_result`.

**`tasks`**: one `AbortController` per started step, where a step is either asking for approval or running a tool. This map survives a reconnect, so `updateTasks()`, the function that starts and aborts steps, skips a needed step that has an entry: `if (tasks.has(key)) continue;`. It is called once after the complete history replay and again after each streamed event, so calls that later history closed are never started.

**`done`**: whether the turn is over. `session.status_running`, `user.message` and `user.define_outcome` set it back to false, which keeps an earlier finished turn in the history from ending the loop. `session.status_terminated` and `session.deleted` empty `calls`.